It is late, and Kwame just wants one failed memory-cleanup job out of his list without writing a program. He is a hobbyist building a recipe agent, he has a terminal open and an Anthropic API key in his environment, and he isn't sure what to put in the request body.

The body stays empty. On the Claude API, the job is a dream (an asynchronous job that reorganizes a memory store), and Archive a Dream in the research-preview Dreams API is a POST with `Content-Length: 0`:

```bash
curl https://api.anthropic.com/v1/dreams/$DREAM_ID/archive \
    -X POST \
    -H 'Content-Length: 0' \
    -H 'anthropic-version: 2026-10-21' \
    -H 'anthropic-beta: dreaming-2026-04-21' \
    -H "Authorization: Bearer $ANTHROPIC_API_KEY"
```

Kwame sets `DREAM_ID` to the `drm_...` value. His `failed` dream qualifies, as would a `completed` or `canceled` one, while a `pending` or `running` dream returns a 400 error. The action can't be reversed.